**Q: I inherited a Kubernetes cluster running a Claude Platform MCP tunnel through Helm. I expected a Secret called `mcp-tunnel-token`, and it isn't there. Did someone delete it?**

It may never have existed. For MCP tunnels on Claude Platform (research preview), the Secrets in a Helm deployment depend on how the tunnel was set up. With programmatic access, the setup component creates a single Secret named after the Helm release, so a release called `mcp-tunnel` yields a Secret called `mcp-tunnel`. Without programmatic access, the operator creates two Secrets by hand: `mcp-tunnel-token` and `mcp-tunnel-cert`.

Look for a Secret with the release's name. If you find it, the previous owner probably used programmatic access, and that is the Secret to delete when you tear the tunnel down.